A language-tutoring site running on PHP wants to try a Claude API feature that is still in beta. The developer has seen raw HTTP requests that opt in with a header, so he copies the idea and puts `anthropic-beta` into the extra headers of each call.

The Anthropic PHP SDK has a dedicated route for this. Betas are sent through the `betas` parameter of a beta method, and that parameter should be used in place of an `anthropic-beta` header. The `extraHeaders` option of `RequestOptions::with()` adds or replaces request headers in general, but it is not the way to opt in to betas.

For the tutoring site the change has two steps. He deletes the `anthropic-beta` entry from `extraHeaders`, then calls the beta method for the feature and passes the betas he needs in its `betas` parameter. Anthropic's "Beta headers" guide has more on betas.